**We already push `CLAUDE_STREAM_IDLE_TIMEOUT_MS` through Claude Code's managed settings. A colleague then added a stream idle timeout to our Claude Desktop configuration with a different value. Which one actually applies?**

For sessions that the desktop app starts, your colleague's value wins. In Claude Desktop on 3P, while the key `inferenceStreamIdleTimeoutSec` is set, it takes priority over `CLAUDE_STREAM_IDLE_TIMEOUT_MS` in Claude Code's managed settings. That precedence covers sessions launched by the app and holds only as long as the key is set.

The desktop key applies to the Gateway provider only, exists since version 1.44121.1, and takes an integer number of seconds from 300 to 1,800.